Two kinds of request fall outside an organization owner's reach when setting up an Enterprise Admin API key in Claude Enterprise. One is a scope (a permission on the key) that isn't part of the Compliance API, for example `write:members` for managing invites or `read:analytics` for reports. The other is a key for an organization that isn't the owner's own. In either case the person to ask is the primary owner, who is able to select any scope.